The quote generation API tool comes into play partway through the car insurance chat in Anthropic's customer support agent guide. Its trigger is the customer expressing interest in an insurance quote. Claude first asks a set of questions to determine the appropriate quote, adjusting them according to how the customer responds. It then sends a request to use the tool, passing along the necessary information that it collected from the customer.